**How to write self-improving skills, according to the Warp team**

Warp, the AI-powered terminal and agentic development environment, runs agents on skills, which are files that hold knowledge outside the raw prompt. A base skill carries the domain instructions, and an improver skill edits the base skill using human feedback. These steps come from the Warp team's tips in an August 26, 2026 article on claude.com.

1. **State principles, not rules.** Founder Zach Lloyd's advice is: "Construct the skill as though you're instructing a smart person, not like you're programming a computer." He says a direction such as "Look for repeated code" serves better than exhaustive variable naming rules.

2. **Give the reason behind each rule.** With the rationale in hand, the agent can reason about the problem instead of following rigid instructions, which allows better generalization.

3. **Keep the file small.** Use progressive disclosure, meaning that the skill points to resource files and scripts instead of dumping everything into context at once. When a script is bundled with the skill, the agent does not need to write fresh code on every run.

4. **Collect feedback where people already work.** Comments made directly on a pull request or issue are good examples. Capture should be automatic, with no extra submission step. "Low friction is what keeps signal flowing," Lloyd notes, and he warns that making it too hard means getting no feedback and being unable to improve the skill.

5. **Invest extra effort in the improver skill.** The work pays off beyond the immediate loop because improvers are very reusable. In Lloyd's view, once the domain-specific knowledge is set aside, a code review agent's improver differs little from any other agent's improver.